A platform engineer at a marketing agency has been registering and cleaning up the team's reusable Claude capabilities with a folder of curl commands. New teammates keep mixing up which command uses which URL, so he wants one Python module for the whole job.

The Skills resource of the Anthropic Python SDK, reached as `client.skills` on the SDK's client object, offers four methods:

```python
skill = client.skills.create(**params)     # POST /v1/skills
skill = client.skills.retrieve(skill_id)   # GET /v1/skills/{skill_id}
page = client.skills.list(**list_params)   # GET /v1/skills
deleted = client.skills.delete(skill_id)   # DELETE /v1/skills/{skill_id}
```

Creating and retrieving each return a `Skill`. Listing returns `SyncPageCursor[Skill]`, a page type holding skills, and deleting returns a `DeletedSkill`. The two methods that act on one existing skill, `retrieve` and `delete`, take its ID, while `create` and `list` take keyword arguments.